**Resolution tiers in the Zoom Video SDK for Web**

Resolution tiers in the Zoom Video SDK for Web depend on the size of the session, as listed in the Video SDK Web reference of the partner-built Zoom plugin in anthropics/knowledge-work-plugins. There are three tiers. A 1:1 call goes up to 1080p, a small group goes up to 720p, and a larger session is adaptive. The reference gives no participant counts for the small or larger categories.